Two teams at a hotel chain, the front desk group and the events group, have each written guidance for the company's one agent about cancelled bookings. Both gave their work the same title, and a reviewer has to decide what should happen when both arrive.

The skill-shipping checklist in `CONTRIBUTING-skills.md`, a template from Anthropic's single-agent-loop-kit, covers this. A skill is a piece that the agent loads on demand, and it is ready for review only if its name is not taken. The checklist states the required behavior: "Two skills with one name must fail to load, not replace each other." The clash then shows up as a failure, and neither team's skill is swapped for the other's.

The same checklist requires a named owner for every skill. The later team picks an unused name and lists its owner before asking for review.